**Token price, cost per task and latency on Claude Platform**

Three quantities shape the economics of a Claude API application, and Claude Platform documents them in different places.

The first is the token price. The Pricing page, `https://platform.claude.com/docs/en/about-claude/pricing.md`, states current pricing per million tokens, for input and for output. Pricing also appears on the Models Overview page, `https://platform.claude.com/docs/en/about-claude/models/overview.md`, beside the current model IDs, context windows and comparative latency of all Claude models. The overview suits a first comparison of candidates, since it holds those four kinds of information on one page.

The second quantity is the cost of finishing a task. The cost optimization page, `https://platform.claude.com/docs/en/about-claude/models/optimizing-for-cost-and-intelligence.md`, compares effort settings and models by cost per task. It reports measured cost levers, describes cache and batch savings, and covers budget controls and guidance on using multiple models. A developer who knows the per-token rates and wants to know which change would lower the bill reads this page.

The third quantity is latency, the time that a response takes. Comparative latency across models is on the Models Overview page. For an application that is already running, the Reduce Latency page, `https://platform.claude.com/docs/en/test-and-evaluate/strengthen-guardrails/reduce-latency.md`, lists ways to reduce latency and explains how to measure it. One time-related topic sits on the cost optimization page despite that page's name: how to tell the model that time matters and how to show it the elapsed time.